A release-notes generator that Tomasz wrote with the Claude Agent SDK runs across many repositories, and each repository's own hooks keep firing and slowing it down. He wants them silenced while his application's callbacks keep working.

Passing `disableAllHooks: true` in the Agent SDK's `managedSettings` option does this. It stops user, project and local hooks, along with hooks declared in agent frontmatter or in the SDK's `settings` option. Two kinds keep running: the application's SDK hook callbacks, and hooks that an administrator set in managed settings. Tomasz's application can't turn the administrator's hooks off.

The key requires Claude Code v2.1.309 or later, or TypeScript Agent SDK v0.3.309 or later. Values in `managedSettings` are parent settings, so on a machine with administrator-deployed managed settings Claude Code can ignore them unless the administrator lets an embedding host add policy.